`eager_input_streaming: true` is the per-tool setting that takes the place of the `fine-grained-tool-streaming-2025-05-14` beta header on Claude Opus 5.6. The swap applies to code migrating from Claude Opus 4.5 or Claude Opus 4.1. Remove the header from the request, then add the setting to each user-defined tool that needs fine-grained streaming:

```text
eager_input_streaming: true
```